# Design Note: A Detail Screen for Managed Agents Sessions

**Goal.** Show one Managed Agents session in an internal dashboard, using the JSON object that the Claude API's beta Get Session endpoint returns. The layout below follows the fields of the example 200 response, which has `type: "session"`.

**Header panel.** Display `title`, `status` (such as `"idle"`) and the `sesn_...` value in `id`, followed by `created_at`, `updated_at` and `archived_at`. A details drawer holds `agent`, `async_tools`, `budget`, `metadata`, `environment_id` (`env_...`), `vault_ids` (`vlt_...`) and `deployment_id`. When a budget is set, its amount is in cents, so "500" renders as $5. The example has `budget: null`, so the panel needs an empty state.

**Resources panel.** Each item in `resources` has a `sesrsc_...` ID and a `mount_path`, but the other fields vary by `type`, so the renderer branches:

| `type` | Extra fields | Example mount |
|---|---|---|
| `file` | `file_id` | `/uploads/receipt.pdf` |
| `github_repository` | `url`, `checkout` (`{"name": "main", "type": "branch"}`) | `/workspace/example-repo` |

**Outcomes panel.** Render one row per `outcome_evaluation` entry in `outcome_evaluations`, keyed by `outcome_id` (`outc_...`). The columns are `description`, `result` (for example `"satisfied"`), `explanation`, `iteration` and `completed_at`.

**Usage panel.** From `usage`, show `input_tokens`, `output_tokens`, `cache_read_input_tokens`, and both counters in `cache_creation`: `ephemeral_5m_input_tokens` and `ephemeral_1h_input_tokens`. Add `web_search_requests` and `web_fetch_requests` from `server_tool_use`, and `list_cost`, which pairs a string `amount` with a `currency` such as `USD`.

**Timing.** The panel takes `duration_seconds` and `active_seconds` from `stats`. The `usage` object also has an `active_seconds` field, so labels should state which object a number came from.